A graduate student planned to spend her weekend rewriting a large part of one lesson and sending it in as a finished contribution. She worried the effort might duplicate someone else's or miss what the maintainers wanted.

The contributing guidelines for the Bedrock edition of Anthropic's Prompt Engineering Interactive Tutorial set out three checks to make before sending a pull request. First, she should be working against the latest source on the *main* branch. Second, she should look through open and recently merged pull requests in case somebody has already addressed the problem. Third, because her rewrite counts as significant work, she should open an issue to discuss it. The guidelines give their reason for that last step in plain words: "we would hate for your time to be wasted."